A pause of 0 to 100 seconds is available in Anthropic's Browser Automation Demo (claude-quickstarts, `browser-use-demo`) through `wait`, whose duration is required. A closer look at part of the page comes from `zoom`, given a region as x1, y1, x2, y2, and an image of the current viewport comes from `screenshot`. Directional scrolling, with scroll_direction, scroll_amount and coordinate all required, is handled by `scroll`. All four actions have computer use counterparts.